**We're moving part of our traffic from the Claude API to Claude Platform on AWS. Today the key decides the workspace. Same deal over there?**

No. On the Claude API, the Developer API key's type and scope settle which workspace a request runs in. A key scoped to one workspace stays in that workspace, and with an organization-scoped key you send a workspace ID header on each request to choose.

Those key types don't apply on Claude Platform on AWS or on Claude Models on Google Cloud (Anthropic managed). On both, the request names its workspace. Claude Platform on AWS reads it from the `anthropic-workspace-id` header, while Claude Models on Google Cloud (Anthropic managed) takes it from the base URL. Your cloud provider's identity and access management (IAM) controls who may call the API there.